**Reference: which seat a new member receives in a Claude Team or Enterprise organization**

On plans with more than one seat type, the way a person joins affects the seat they are given.

| Joining method | Seat assigned |
|---|---|
| Invite link | Lowest available seat tier, or a standard seat if none are available |
| Member-to-member invite | Lowest available seat tier, with the default member role |
| JIT provisioning | Highest-available seat type at first login |
| SCIM provisioning (Enterprise only) | Distributed from highest to lowest available |

An invite link is a shareable link that Admins and above generate; organizations with single sign-on (SSO) cannot use it. A member-to-member invite is one that any member, including a non-admin, sends by email from the account selector in Claude when the feature is enabled. The teammate's address must match an allowed domain.

The other two methods require SSO and apply to people assigned to the Anthropic app in the Identity Provider. Just-in-time (JIT) provisioning creates the account when the person first logs in. SCIM directory sync provisions people automatically until the plan's total seat count is reached, and it removes them from Claude when they are removed from the Identity Provider. On single-seat Enterprise plans, both JIT and SCIM assign the Enterprise seat.

Admins and above can correct a JIT or SCIM assignment by reassigning the seat type in Organization settings > Members. Group mappings, which can be enabled with either method, provision users straight into a chosen role and seat tier. New users can be provisioned only when seats are available, and ensuring this falls to an Owner or Primary Owner. Anthropic advises monitoring usage and adding seats proactively.